**If I see someone behaving badly at Code with Claude, I can report it without giving my name, correct?**

Correct. The Code with Claude Code of Conduct allows reports to be made personally or anonymously. You can reach conference staff at the registration desk at the main entrance throughout the conference, or by email at codewithclaude@regsvc.com. A witness who feels comfortable doing so may first tell the person that the behavior is inappropriate and ask them to stop. If the behavior continues, or if you are uncomfortable speaking directly, contact staff as soon as possible. The policy says a staff member will immediately address the issue and take appropriate further action.